**Q: I've sat through plenty of AI courses that left me with nothing but notes. Do I end up with anything usable from AI Fluency for Scientists?**

You build three things during this Claude Academy course, which is in beta. The first is a workspace where Claude already knows your research, so you stop explaining it. The second is an agent that finds the new papers in your field and reports to you every week. The third is a five-task benchmark, a repeatable test made of tasks you care about, that shows whether a new model is better at your work. The course doesn't give a completion badge.